**I'm drawing a data model for Claude user profiles. What boxes do I need, and who writes to each?**

So far I have customer details and messages.

**Answer:** Drop the messages box. Conversation content is not part of a Claude Platform user profile, which represents one end customer, a person or company using Claude through your product.

The contents come from two parties. Your platform supplies whatever details it chooses about the end customer, such as a name or metadata, all of them optional. Anthropic sets any program status or enforcement status. A profile holds nothing beyond those, and it is identified by the opaque `uprof_` ID that Anthropic assigns at creation.